An IT procurement lead has been told to shortlist AI vendors and wonders whether other companies simply picked one or actually tested several. He wants to know how a financial firm made the decision and what tipped it.

At IG Group, the Data and AI transformation team, led by Olga Pirog, ran an experimentation program to evaluate both potential generative AI use cases and technology partners. IG Group tested multiple AI providers during that evaluation, and Anthropic's case study reports that Claude consistently outperformed the competitors. Pirog put it this way: "Claude could solve problems that other models could not." The team was particularly impressed by two things, Claude's reasoning capabilities and its ease of use. For the procurement lead, the method is the useful part: IG Group examined use cases and vendors together before adopting Claude for Work.